**Q: We've got about 1,000 people in our Claude Enterprise org, and my manual SCIM sync has been going for five minutes. Is it stuck? How long should I budget?**

Five minutes is within the expected time at your size. A manual SCIM sync in Claude Enterprise takes roughly one minute per 100 members in the organization, so a 1,000-member organization takes about 10 minutes to fully resync.

The time grows with membership because of what a manual sync does. It rescans WorkOS, the integration that connects your identity provider to Claude, for the full list of members and groups in order to establish an up-to-date baseline. The per-100 figure is an approximation.